**Outgrowing a single-agent architecture**

Anthropic's article "Building multi-agent systems: When and how to use them" (January 23, 2026) lists three signals that a single agent, one LLM in one context window with all the tools, has been outgrown. The agent approaches its context limits, it manages too many tools, or its work splits into parallelizable subtasks. The article adds that these thresholds will shift as models improve and that current limits are practical guidelines, not fundamental constraints.